The context window of Claude Fable 5.1 is 1M tokens. Converting that to familiar units depends on the tokenizer, which splits text into tokens. With the current tokenizer, first introduced with Claude Opus 4.7, 1M tokens comes to roughly 555k words, or about 2.5M Unicode characters. Models from before that change fit about 750k words in 1M tokens, so an estimate carried over from them overstates how much text the same token count holds now.